**Q: What copyright permissions does Anthropic get on code contributed to claude-code-playground?**

Section 2 of the claude-code-playground Individual Contributor License Agreement v2.2, titled Grant of Copyright License, gives a "perpetual, worldwide, non-exclusive, no-charge, royalty-free, irrevocable" copyright license. It goes to Anthropic, PBC and also to recipients of software that Anthropic, PBC distributes. The license lets them reproduce your contributions, prepare derivative works of them, publicly display and publicly perform them, sublicense them, and distribute both the contributions and those derivative works. The grant is made subject to the terms and conditions of the agreement.